Proxying Claude API calls on Deno takes two steps with the Anthropic TypeScript SDK, whose proxy options vary by runtime. First you need an HTTP client that knows the proxy's URL, and then the SDK must receive it through the `client` property of `fetchOptions`. The function that creates that HTTP client is `Deno.createHttpClient`:

```typescript
import Anthropic from "npm:@anthropic-ai/sdk";

const httpClient = Deno.createHttpClient({
  proxy: { url: "http://localhost:8888" }
});

const client = new Anthropic({ fetchOptions: { client: httpClient } });
```